**What the file checks capability does**

The file checks capability, currently in beta, lets Inference hooks check uploaded files and their Microsoft Purview sensitivity labels (MIP labels). Inference hooks are the Claude Enterprise-only feature that sends selected content to an organization's AI security server for an allow or deny verdict. A failed file check counts toward the same circuit breaker as a failed prompt or tool call check, and once that breaker trips, checks of every kind stop. A server that handles only files must still answer the breaker's automatic recovery test request, which is a prompt.